**Monitor and Bash permission rules**

Claude Code's Monitor tool, which runs background watches, uses the same permission rules as Bash whenever it runs a command. Any `allow` and `deny` patterns you have set for Bash therefore apply to it. Auto mode adds a condition: while it is active, Claude Code sets aside allow rules that name `Monitor` itself, along with the other broad allow rules it drops. The classifier then reviews Monitor commands the same way it reviews Bash commands.